Kenji, a backend developer at a travel booking startup, applied a Terraform configuration that registers his company's bucket with Anthropic. The apply succeeded, and now he wants to know what makes one of his workspaces actually write to that bucket.

One more step is needed. In the public beta Anthropic Terraform provider, `anthropic_beta_external_storage` defines a storage bucket in the organization's own cloud account, and Anthropic writes inference data to it from each workspace it is attached to. To use the storage, Kenji has to attach it to a workspace. That attachment is made on a different resource: he sets `inference_data_privacy` on `anthropic_beta_workspace` for the workspace in question. The storage resource describes the bucket, while the workspace resource, through `inference_data_privacy`, is where the two are connected.